**Seeing an approval request for a custom tool**

A script that asks about the temperature with these `query()` options prints `Approval requested for mcp__weather__get_temperature`, then Claude's answer. The log line shows the fully qualified tool name, not the short `get_temperature`. It comes from `canUseTool`, the TypeScript Claude Agent SDK callback that this call reaches in `default` permission mode because the tool is marked `always_ask` (Agent SDK v0.3.301 or later). Returning `allow` with the unchanged input approves the call. Here `weatherServer` is the result of `createSdkMcpServer()`.

```typescript
options: {
  mcpServers: {
    weather: {
      ...weatherServer,
      tools: [{ name: "get_temperature", permission_policy: "always_ask" as const }]
    }
  },
  allowedTools: ["mcp__weather__get_temperature"],
  permissionMode: "default",
  canUseTool: async (toolName, input) => {
    console.log(`Approval requested for ${toolName}`);
    return { behavior: "allow", updatedInput: input };
  }
}
```